Rashid is making an agent that helps a museum's staff draft exhibit descriptions. It has its own persona and has nothing to do with writing code, so Claude Code's coding-assistant behavior gets in his way.

A custom system prompt is the Claude Agent SDK option for such an agent. He passes his own string as `systemPrompt` in TypeScript or `system_prompt` in Python, and the SDK sends only that text, which gives him complete control.

That control has two costs. The tool guidance in the `claude_code` preset, the Claude Code CLI's system prompt, is lost unless Rashid includes equivalent guidance himself. The preset's built-in safety instructions are also absent, so adding the ones his agent needs is his job. CLAUDE.md, output styles and `append` on the preset all keep both, so they are the better fit when only additions are needed.